For Terraform, AWS and direct POST calls against live APIs, one Gusto engineer moves Claude Code to accept edits and checks every tool call himself, because "you're still responsible for what happens." His other work, twenty-minute sessions of endpoint investigations, log audits, connector management and doc ingestion over MCP servers, runs in auto mode, where a classifier screens actions. He prefers it to bypass permissions for guarding against prompt injection and catching drift from the request, and to permission prompts for speed. He is Chad Kunsman of AIT Cloud Engineering, quoted by Anthropic on August 7, 2026.